**Scope of `INSPECTOR_TLS_KEY_PATH` and `INSPECTOR_TLS_CERT_PATH`**

`INSPECTOR_TLS_KEY_PATH` and `INSPECTOR_TLS_CERT_PATH`, the PEM key and certificate paths that put the MCP Inspector web UI on `https`, cover only the UI listener. The MCP Apps sandbox listener and the app-origin listener stay on `http`. The pair also affects the Inspector's CLI client: when both variables are set, its `--print-handoff` flag emits an `https://` deep link.